**Repeated stream endings and misleading reconnects**

A proxy's time limit on long-lived responses is worth inspecting when a session's message stream keeps closing on a Claude Code self-hosted runner (public beta for Team and Enterprise plans; v2.1.287 or later, default `--log-level info`). The sign is many repeats of `SSE stream ended by server`, whereas one occurrence is expected. A reconnect is no proof that the session received data either. Keep reading for another SSE line below it whenever the log shows `SSE reconnected after`.